**A model-selection eval is tied to its prompt and cases**

A model-selection eval runs Claude models on one set of cases with one prompt, where each case is an input plus the answer you expect back. Its result is tied to that prompt and those cases. If you change either of them, the Claude model that is right for the task can change as well, so run the eval again whenever the prompt or the cases change.